# Reviewer briefing: questions to ask of a drafted C&D

This briefing is for anyone reviewing a cease-and-desist (C&D) letter drafted with `/ip-legal:cease-desist --send`, a command of the cease-desist skill in the IP Counsel (`ip-legal`) plugin in Anthropic's anthropics/claude-for-legal repository.

**Can the citations be relied on yet?** The skill treats every `[CITE:___]` as unverified until a citator run. Source attribution tags stay on the draft.

**Is the header on the right documents?** `PRIVILEGED & CONFIDENTIAL — ATTORNEY WORK PRODUCT` belongs on the internal draft, the pre-send brief and the triage memo for a received letter. It must not appear on the outgoing C&D, because the counterparty receives that letter.

**Which jurisdiction did the draft assume?** It assumed the one declared in the matter or in the `Registered in:` footprint of the practice profile, the plugin's configuration file. Where the infringing conduct, counterparty or forum falls outside that, Claude is told to raise a flag before drafting, as the draft may not apply as written.

**Why does location matter?** The skill's explanation is that trademark rights are territorial, so a US registration does not carry over to other countries. It describes copyright as "Berne-multilateral" but enforced jurisdiction by jurisdiction, with statutory remedies such as US §504 statutory damages depending on local law.

**What if the user is not a lawyer?** Before the pre-delivery gate clears, non-lawyer users get a one-page brief for their conversation with an attorney.